# Design note: where tool data goes under programmatic tool calling

Programmatic tool calling (PTC) in the Claude API changes who reads a tool's output. Claude writes code that runs in the code execution environment and calls the developer's tools, so bulky results can be reduced before they reach the model. This note traces the data path in the Claude Cookbook's Python example from November 24, 2025, which ran `claude-sonnet-4-6` on the beta messages API with `"advanced-tool-use-2025-11-20"`.

**Leaving the client.** Every return value is converted to a string before it becomes `tool_result` content:

```python
if isinstance(result, list) and result and isinstance(result[0], str):
    content = "\n".join(result)
elif isinstance(result, (dict, list)):
    content = json.dumps(result)
else:
    content = str(result)
```

The first branch catches non-empty lists whose first item is a string, the second handles remaining dicts and lists, and the third takes the rest.

**Crossing the API.** No special format exists for programmatic calls. Direct and programmatic results alike are sent as `{"type": "tool_result", "tool_use_id": tool_use_id, "content": content}`.

**Arriving.** A result for a direct call, one the model made itself, is seen by the model. A result for a call of type `code_execution_20250825` is seen solely by the code execution container.

**Being used.** Inside the container, Claude's code treated each tool as an async function with a single dict argument and a JSON string as its output:

```python
team_members_json = await get_team_members({'department': 'engineering'})
team_members = json.loads(team_members_json)
```

The same code then summed expense amounts, keeping just the records where `category == 'travel'` and `status == 'approved'`. Because that work happened in the container, the large expense dataset was handled by code and did not have to pass through the model's context window.